During testing of an internal chat tool, a QA analyst named Priya files a bug. She typed "What's 1+1?" and got a correct answer. She then typed "And 3 more?" and the reply made no sense. The developer checks the outgoing requests to Claude on Amazon Bedrock and sees that the second one contained only the words "And 3 more?".

That explains the symptom. Amazon Bedrock and Claude store no messages, so a follow-up sent as a standalone message arrives in isolation. Claude does its best to respond, but it has no knowledge of the earlier "What's 1+1?" exchange and cannot tell what the 3 should be added to.

The fix belongs in the application. It must keep a list of all messages and send the whole list with each follow-up, so that "And 3 more?" reaches Claude along with the first question and its answer.